Field inspectors for a wind-farm operator dictate notes into a laptop, where a Go program tidies them with the Claude API. When the connection drops, the notes vanish and nothing is logged, even though the program handles API errors carefully.

The gap is an assumption that every error from `client.Messages.New` is an `*anthropic.Error`. The Go SDK uses that type for non-2xx responses. Transport-level errors, for example a `*url.Error` wrapping a `*net.OpError`, have other types, so `errors.As(err, &apierr)` returns false and the status switch is skipped. They need an `else` branch:

```go
_, err := client.Messages.New(ctx, params)
if err != nil {
    var apierr *anthropic.Error
    if errors.As(err, &apierr) {
        // switch on apierr.StatusCode
    } else {
        // transport-level error: log err, keep the notes
    }
}
```

Inside the `else` branch, the code works with `err` itself, because `apierr` was not filled in. Network failures belong to the retryable category.